The `claude-quickstarts` repository hosts Anthropic's reference implementation of Claude's computer use tool at https://github.com/anthropics/claude-quickstarts/tree/main/computer-use-demo. It is a complete working example with four parts. `Dockerfile` defines a containerized environment suitable for computer use. `computer_use_demo/tools` holds the implementations of the tools. `computer_use_demo/loop.py` is an agent loop that calls the Claude API and runs those tools. A web interface ties together the container, the loop and the tools.